# Model cards: computer use and per-message effort on the Anthropic-managed Google Cloud platform

These cards apply to Claude Models on Google Cloud (Anthropic managed). Computer use is supported there, although the complete list of accepted tool versions is unconfirmed, meaning not verified either way. Per-message effort is a beta feature that sets `effort` through the `output_config` of a system message; its beta name is `mid-conversation-output-config-2026-07-01`.

**Claude Opus 5.6 and Claude Sonnet 5.6**
- Computer use: both reject `computer_20251124`. Send `computer_toolset_20260801`.
- Per-message effort: beta.

**Claude Fable 5.2 and Claude Mythos 5.2**
- Computer use: both reject `computer_20251124`. The rejection is not particular to this platform. It happens everywhere except Amazon Bedrock, so an integration that used this tool version with these models on Bedrock will fail when moved here.
- Per-message effort: beta.

**Claude Fable 5.1 and Claude Mythos 5.1**
- Computer use: accepted tool versions are unconfirmed.
- Per-message effort: beta.

**Claude Opus 5.5 and Claude Opus 5**
- Computer use: accepted tool versions are unconfirmed.
- Per-message effort: beta.

**Claude Sonnet 5.5 and Claude Haiku 5.5**
- Computer use: accepted tool versions are unconfirmed.
- Per-message effort: beta.

A model without a card, such as Claude Opus 4.6 or Claude Sonnet 5, is outside the per-message effort list for this platform. Where a card says that tool versions are unconfirmed, check whether the computer use documentation names this platform, and otherwise test the model and tool version together before shipping.